The regulatory-legal plugin's cold-start-interview skill (anthropics/claude-for-legal) reports every integration in one of three states, using this form:

```
- ✓ [Integration] — connected (tested)
- ⚪ [Integration] — configured but not verified. Open your MCP settings to confirm.
- ✗ [Integration] — not found. [Feature] will fall back to [manual alternative]. [How to connect.]
```

The ⚪ state is used when Claude has no way to test the connection, and it comes with a one-line how-to. The ✗ state names the manual fallback and explains how to connect.